Status codes `400` and `422` from a proxy trigger a resend on a self-hosted Claude Managed Agents server that asks for server-side fallback. The proxy is the one that `ANTHROPIC_BASE_URL` names, and what it may object to is the `fallbacks` field or the `anthropic-beta: server-side-fallback-2026-07-01` header. The repeated call has neither. Both additions appear by default with the `anthropic` provider, the only provider where they can be requested, because `true` is the default of `inference.model_fallback` (`CMA_INFERENCE__MODEL_FALLBACK`).